**Claude Code refusal: `runs git outside it`**

The phrase `runs git outside it` appears when Claude Code refuses a Bash or Monitor command in a session isolated in a worktree. The command pointed git at the main checkout (called the shared checkout in the message) or at another worktree inside the main checkout. The refusal explains the rule and the remedy:

```text
Refusing to run it — a worktree-isolated session's git commands must stay in its own worktree. Run the equivalent there, without that path.
```

Those instructions are for Claude, so you don't need to act.